# How to use a Vault Agent token file with self-hosted Claude Managed Agents

Suppose that Vault Agent already runs beside your server and keeps a current HashiCorp Vault token in a file. A self-hosted Claude Managed Agents server can log in with that file and keep vault credentials in Vault. These steps assume Docker Compose, where settings go in `compose.config.yaml`.

1. **Select the store.** Set `secret_store.type` to `hashicorp_vault`. With no type, vault credentials remain in the database, and the Vault settings apply only under this value. The other values are `aws_secrets_manager`, `gcp_secret_manager`, and `azure_key_vault`.
2. **Choose a prefix.** A type makes `secret_store.prefix` required. Each secret that the server creates has a name beginning with it. For Vault, as for AWS Secrets Manager, it must end with `/`; Azure Key Vault needs `-`, and Google Cloud Secret Manager takes `-` or `_`.
3. **Give the address.** `secret_store.address` is required and holds Vault's `https://` URL.
4. **Point at the token.** Put the file's path in `secret_store.token_file`. Leave out `kubernetes` and `approle`, because exactly one of the three login methods must be set.
5. **Add optional settings.** `secret_store.mount` is the path of the KV version 2 secrets engine, `secret` by default. `secret_store.ca_cert_file` names a PEM file with the certificate authority that signed Vault's certificate. `secret_store.namespace` names a Vault Enterprise namespace holding the mount and login method. The last two have no default.

```yaml
secret_store:
  type: hashicorp_vault
  prefix: cma/
  address: https://vault.example.com
  mount: kv
  ca_cert_file: /etc/cma/vault-ca.pem
  token_file: /run/vault-agent/token
```

6. **Apply the change.** Run `docker compose restart cma-server`, then check that `docker compose ps cma-server` shows `healthy`. The restart succeeds even if the server can't start.